**Experienced with the Messages API, new to threads. Is trying `thread` an all-or-nothing move for a ZDR organization?**

No. Using message threads on the Claude API (`thread` on `/v1/messages`) does not affect your use of other features that are eligible for zero data retention (ZDR). Prompt caching or token counting elsewhere in the organization, for instance, keep their eligibility.

The threaded conversation is another matter. Threads are not eligible under Legacy ZDR or Enterprise Frontier Safeguards (EFS ZDR, in beta), and the thread's retention covers the whole conversation, including async tool calls (the wait tool or `status: "running"` results) running on it. Some requests with `thread` are also rejected under both arrangements with a `400` `thread_unsupported_request` error; in that case, send the full conversation without `thread`.